**I'm used to adding beta headers by hand for new Claude API features. What should I add to my SDK calls before using Managed Agents outcomes?**

You add nothing. The SDK attaches the `managed-agents-2026-04-01` beta header automatically to every `client.beta.sessions.*` call, including `client.beta.sessions.create` and `client.beta.sessions.events.send`. Outcomes, where a session iterates on a deliverable until a grader finds that it meets your rubric, need no header beyond that one. To use the feature, create a normal session and send it a `user.define_outcome` event with a `description` and a `rubric`, and leave header handling to the SDK.